Researching a company, pulling records from a CRM and scanning Slack for context can be three separate pieces of one complex task. A Claude plugin can hand each piece to a different specialized helper, which concentrates on that piece and starts with a fresh context window. The helpers may work at the same time or one after another. In a Claude plugin, these helpers are called sub-agents.